A team comparing the Claude API with Claude Platform on AWS for an agent that runs commands and edits sandbox files will find no difference in listed support. Either platform covers all models, and either one offers the capability in beta. In both cases the route to these built-in tools, called the agent toolset, is the Managed Agents API of Claude Managed Agents.